An auditor who asks "which specific lot was sold" needs lot detail, and the report catalog of the tres-report-advisor skill calls one TRES Finance report essential for that question. The same export serves auditors who want the full chain from acquisition to disposal, tracks lots across wallets, traces tax lots and verifies first-in-first-out or last-in-first-out (FIFO/LIFO) ordering. That report is Cost Breakdown Raw Transactions.